At a small biotech, a project manager sees that the design workflow scored a protein already known to stick to the target well above shuffled and fake versions. He asks whether that test means the new candidates stick too.

Binder-gauntlet, the skill in Anthropic's `life-sciences` repository for designing and checking de novo miniprotein binders, has a caveat for exactly this. Its honest-limits language, in `references/honest-limits.md`, reads: "The controls show the pipeline is not trivially fooled — it separates a known binder from scrambled and decoy sequences — not that these designs bind."

The controls are a test of the pipeline. Passing them shows that the pipeline can tell a real binder apart from scrambled and decoy sequences. Binding by the new designs is a separate claim that the controls do not establish, so the manager should not report the candidates as binders on that basis.